**Q: A colleague told me `unwrap` doesn't belong in anthropic-sdk-rust examples, even short ones. True?**

A: Your colleague is right. The style notes in the CLAUDE.md of Anthropic's Rust SDK say that examples use `?`, not `unwrap`. The same notes carry two other small rules that apply while writing code for the repository. A value that comes from a known set is modelled as an enum, not as a string that code compares. A message is written at the place where it is printed or returned, not stored in a `const`.